**Pointing users to a web address from a Claude Code mod**

A Claude Code mod that needs to show a web address with a readable name can draw both on one line: the name first, then the URL written out as text. A click is not guaranteed to open the page, because that behavior is up to the user's terminal. The interface element that produces this line is `Link`, where `label` supplies the name and `href` supplies the URL. The JavaScript below draws a link to the Claude Code docs:

```javascript
Link({ href: 'https://code.claude.com/docs', label: 'Claude Code docs' })
```